An insurer's IT head wants agents to work with the software that processes claims, but replacing that software looks like a job too large to staff. Curative once saw it similarly: its team had sized building a claims system alone at 100 engineer-years.

Anthropic's November 10, 2026 article reports that 13 Curative engineers rebuilt the company's bespoke claims, prior authorization and finance systems in 2026 with Claude Code. All of Curative's agents sit on those systems.

CEO Fred Turner said the company is not trying to plug its agents into a claim system. He described what they built: "The claim system is Python running in AWS, and it has an MCP and it has an API, and Claude wrote it, so it understands it."